**Defaults and exceptions: two layers of settings for built-in agent tools**

Eight prebuilt tools come with `agent_toolset_20260401`, the toolset of Claude Managed Agents, and their settings are written in two layers so that a shared rule is stated once. The entry itself sits in the agent's `tools` array and needs nothing beyond `"type": "agent_toolset_20260401"`. Both layers are optional additions to it.

The lower layer is `default_config`, an object of the form `{ "enabled": bool, "permission_policy": {...} }` that reaches every tool in the set. The upper layer is `configs`, an array in which each item singles out one tool and overrides the default for it.

```json
{
  "tools": [
    {
      "type": "agent_toolset_20260401",
      "default_config": { "enabled": true, "permission_policy": { "type": "auto" } },
      "configs": [
        { "name": "web_fetch", "enabled": false },
        { "name": "web_search", "enabled": false }
      ]
    }
  ]
}
```

Here the lower layer turns everything on and the upper layer takes the two web tools back out. What remains is `bash`, `read`, `write`, `edit`, `glob` and `grep`, all governed by the `auto` permission policy.

A permission policy determines how a tool's calls are cleared to run. With `auto`, the server looks at each call separately, weighing the tool, its input and the session content up to that moment, and then runs the call, denies it, or pauses for your approval. This is the recommended policy for the agent toolset, yet the toolset does not start with it, and neither does an MCP toolset. It takes effect only where it is written out, as in the `default_config` above.